During a pilot at a water utility, Ben Adeyemi signed in to Claude Desktop and read the **Apply settings from your organization?** window carefully. The address under **Gateway base URL**, the one the app would use for model inference, showed a domain that was not his agency's Claude for Government host.

In that case Ben should not click **Allow**. The repair is made in the app's configuration window:

1. Open it from the **Developer** menu with **Configure Third-Party Inference**.
2. In the **Source** section, correct the **Bootstrap config URL**.
3. Click **Apply Changes**.
4. Click **Save & Restart**, which relaunches the app with the corrected address.

If the **Developer** menu is absent, he first enables developer mode again through **Help**, **Troubleshooting**, **Enable Developer Mode**.